**Q: My first Asana API call came back and the task name isn't at the top level of the JSON. Where do results and errors end up?**

The Asana REST API wraps payloads in a `data` envelope. As the asana-api skill's reference in Anthropic's claude-tag-plugins repository describes it, reads return `{"data": ...}`. Writes send `{"data": {...}}` and return their result under `data` too. Completing a task, for example, sends this body:

```json
{"data":{"completed":true}}
```

Errors have a different shape: `{"errors": [{"message","help","phrase"}]}`, with no `data` at all. The skill's rule for callers is to always read `.data`, or check `.errors`, and never read the top level.